When Anthropic has verified the identity of a plugin's developer, the Claude marketplace shows the developer tier Verified on the plugin's listing. One developer with a plugin at this tier is "system operator". The plugin it makes tells people where the chip is in a passport or ID card and how to read it with an iPhone, and it is listed as Superpass.